The prompt box in the Claude Code VS Code extension is where you write to Claude and control the conversation. It sits at the bottom of the chat panel, below the conversation itself. Two keys govern typing there: `Enter` sends the prompt, and `Shift+Enter` adds a new line to the text you are writing.